**Q: I've got my key in `my-agent/.env`. My understanding is that `/wrap-up` from launch-your-agent then pulls live data instead of just describing local files. Correct?**

Yes. When `my-agent/.env` holds a key, the `wrap-up` skill in anthropics/launch-your-agent has Claude `source` that file and refresh the live Claude Managed Agents state through the API. It fetches three things:

- each session's `status` and `outcome_evaluations[]`
- the deployment's `status` and `schedule.upcoming_runs_at`
- the latest `usage`

The skill points Claude to `../launch-your-agent/references/cma-api.md` for the API shapes. It also gives a parsing rule: responses are parsed with python using `strict=False`, never with jq. Without a key, the wrap-up stays describe-only.